**Rust: added the `anthropic` crate with its OpenTelemetry feature. What are the tracing settings called, and how do I silence one client?**

To silence a single client in the Anthropic Rust SDK, call `.open_telemetry(false)`, which turns its spans off. For what goes into spans, `Traces::content_mode()` decides whether prompts and responses are recorded (the default, `metadata_only`, omits them), and `Traces::max_content_bytes()` changes the 0.75 MB content limit of each span. `.conversation_id()` links several calls into one conversation; that ID is exported in both content modes, so it must hold no secrets or personal data. `OpenTelemetry::tracer_provider()` selects the tracer provider that receives the spans, and `OpenTelemetry::propagation()` can stop trace context and baggage headers while spans continue. Settings passed through `.open_telemetry()` override the tracing environment variables as a whole.